Timing logs, application code and a timed baseline run are the three kinds of evidence that show where a Claude API application spends its time, and that order runs from cheapest to most expensive. The logs are records the application already keeps, so reading them is unbilled. Reading the code is unbilled too. The baseline run times the current setup by sending real requests, which spends API money, so it waits until the person paying has approved it.